A project needs React 18+ as well as a Zoom Video SDK account and credentials before it can use Zoom's video hooks for React. With those in place, the Zoom plugin's React Hooks reference gives a pair of npm commands, to be run in this order:

```bash
npm install @zoom/videosdk
npm install https://github.com/zoom/videosdk-react/releases/download/v0.0.1/zoom-videosdk-react-0.0.1.tgz
```

The second line points npm at a `.tgz` tarball attached to a GitHub release, and that archive supplies the package `@zoom/videosdk-react`.